**"View effective role" in Claude Enterprise**

"View effective role" opens a modal listing every capability, admin permission and connector that a Claude Enterprise member has across all of their roles. Each item carries a "Granted by" label that names the role providing it. To reach it, go to Organization settings > Members, open the "⋮" menu on the right side of the member's row and select the option. Organization settings > Groups offers the same check for a group.